During a busy weekend, someone at a food-delivery startup patched the live Claude agent and a memory store directly, bypassing the repository. On Monday, Lena considers writing a script that compares the files with what is deployed.

`ant apply` (`ant` CLI 1.30.0 or later) already tracks changes in both directions, using entries in its lockfile, `claude-lock.json`:

| What changed | What `ant apply` checks |
| --- | --- |
| The file was edited | `hash`, a fingerprint of what it last sent |
| An agent or skill was edited outside the files | The recorded version against the current one |
| Any other resource was edited outside the files | The `updated_at` timestamp recorded in `stamp` |

The weekend patch to the agent is therefore detected by version, while the patch to the memory store is detected by timestamp. An edit that Lena makes to a file in the repository is detected through `hash`.